**Moving a Python environment and its dependency files to the renamed SDK**

Two places can hold a reference to the old Claude Code SDK package in a Python project: the installed environment and the files that declare dependencies. For the environment, run the uninstall command first:

```bash
pip uninstall -y claude-code-sdk
```

Follow it with the install command:

```bash
pip install claude-agent-sdk
```

For the files, look in `requirements.txt` or `pyproject.toml` for a `claude-code-sdk` entry and, where one exists, write `claude-agent-sdk` in its place, the package name of the Claude Agent SDK.